**"But it was trained on so much"**

A screenwriting tool lets writers workshop a script with Claude across a long chat. One writer objects to any talk of limits, reasoning that a model trained on a vast amount of text must be able to hold any conversation in mind.

The writer is mixing up two things. The training corpus is the large body of data a language model learned from. The context window is separate: it is the amount of text the model can look back on and reference while generating, a kind of "working memory."

Window size is what matters for the developer's design. A larger context window lets a model process and respond to lengthier, more complex prompts, such as a long stretch of script plus notes. A smaller one might limit the handling of long prompts or the model's coherence over extended conversations.